# Handoff memo: cloud setup and offboarding for end customer ZDR

You're inheriting the process through which our end customers (the companies using our Claude-based product) apply to Anthropic for zero data retention (ZDR) on Covered Models. We serve Claude on the Claude API and on three cloud platforms. These points are hard to undo or depend on order.

**Links we can't remove.** Offering ZDR on Amazon Bedrock requires linked AWS accounts, and on Claude Models on Google Cloud (Google managed) it requires linked Google Cloud projects. We can't unlink those ourselves, so confirm each one before linking. Microsoft Foundry works differently: we ask our account team to link the Foundry organization.

**ZDR can be wider than one end customer.** On all three cloud platforms, ZDR can cover the whole account, project, or subscription. Don't design the traffic split from guesswork. Ask the account team how approved end customers' requests should be sent. One rule is already firm: on Claude Models on Google Cloud (Google managed), the project that serves unapproved end customers must not have ZDR on.

**Offboarding has a sequence.** We keep two workspaces, one with ZDR for approved end customers and one with 30-day retention for everyone else. When we stop offering ZDR to an end customer, we do two things in this order:

1. Tell the end customer.
2. Move their requests to the workspace with 30-day retention.

If a routing change arrives for review as part of an offboarding, confirm that the notice has gone out before you approve it.